Developers working in Python, Node, .NET or Go each have a software development kit for Deepgram, according to the README at third_party/Deepgram in the Claude Cookbooks. All four kits are hosted under github.com/deepgram. Go developers use deepgram-go-sdk, .NET developers use deepgram-dotnet-sdk, Node developers use deepgram-node-sdk, and Python developers use deepgram-python-sdk.